**An allowlist that survives the move to ARNs**

Kofi manages Claude Code for a telecom engineering department and limits staff to approved models. He is about to route each Opus version to its own Amazon Bedrock inference profile, and he expects to rewrite the approved list with every ARN so that Opus isn't blocked.

The rewrite is unnecessary. Claude Code's `modelOverrides` setting, which maps Anthropic model IDs to provider strings, works alongside the `availableModels` allowlist. Claude Code evaluates the allowlist against the Anthropic model ID and not against the override value. Kofi's existing `"opus"` entry in `availableModels` therefore continues to match after he adds this mapping:

```json
{
  "modelOverrides": {
    "claude-opus-4-7": "arn:aws:bedrock:us-east-2:123456789012:application-inference-profile/opus-prod"
  }
}
```

The allowlist check looks at `claude-opus-4-7`, and the request to Bedrock carries the ARN.